The Fastmail MCP server in the Claude marketplace provides five note tools:

```
create_note
read_note
add_to_note
search_notes
delete_note
```

Besides these, the server also offers the tools `list_identities` and `set_memo`. It is meant for Fastmail customers and accounts, and MCP is an open standard for how AI clients talk to external data and tools.